**Raising effort for one hard turn without giving up the prompt cache**

Halfway through a long chat on Claude Fable 5.2, a user asks something much harder than before, and the application wants deeper thinking from that point. The goal is a new effort level with prompt cache hits intact. Editing `output_config.effort` from one request to the next is the approach to avoid here. The change belongs in a `role: "system"` message added to the conversation, a feature named per-message effort. It is a beta, usable where your platform supports it.